A telecom provider's field-service app uses Claude with packaged instructions for technicians. A developer fixed one sentence in the router-installation package, reran the single test that had failed, and wants to release. Meanwhile, a package for a discontinued modem is still deployed.

Both cases fall under the final lifecycle step for Agent Skills, iterate or deprecate. An Agent Skill is a directory containing `SKILL.md` and bundled files, and its evaluation suite is the set of representative queries used to test it.

A new version should be promoted only after the full evaluation suite passes, so rerunning one test isn't sufficient for the router Skill. Skills should be updated when workflows change or evaluation scores decline. They should be deprecated when evaluations consistently fail or the workflow is retired, and a retired workflow is the reason to deprecate the modem Skill.